Local sessions, in Compliance API terms, are sessions on users' machines, and the local session endpoints return their transcripts. A transcript is captured while the user is signed in with their Claude Enterprise account. The endpoints cover these products:

- Cowork
- Claude Code
- Claude Science
- Claude for Microsoft 365
- The Claude add-ins for Google Docs, Google Sheets, and Google Slides
- Claude in Chrome

Like the other content endpoints, they serve Claude Enterprise data only.